**Seeing where an environment variable credential's secret is substituted**

Three questions about an environment variable credential in an Anthropic vault can be answered from Terraform. The outbound hosts on which the secret value gets substituted are described by `networking`. The part of the outbound request that receives the value is described by `injection_location`. The variable's name is the String `secret_name`. Together these make up `auth.environment_variable` in the `anthropic_beta_vault_credential` data source of the Anthropic Terraform provider, a public beta release.

```
auth.environment_variable.networking
auth.environment_variable.injection_location
auth.environment_variable.secret_name
```